Operators of a greenhouse-control agent set the Claude model ID in a config file. The agent lets Claude carry on while a long irrigation test runs. One site typed in a model older than Claude Opus 4.8 and now sees a 400 error on every request, and the developer's hard-coded allowlist will go stale with the next model release.

The agent depends on async tools, which need Claude Opus 4.8 or a newer model. An older model gets a 400 error for any request holding the wait tool (`wait_20261101`), a running result (a `tool_result` with `status: "running"`), or a late result (a further result for the same call). A wait tool declared from the first request fails immediately.

On the Claude API, the agent can look up the configured model in the Models API and read `capabilities.async_tools.supported` before sending anything. That check also covers models released after the allowlist was written.